**Q: We have one machine on a Claude Code build older than v2.1.238, and its Remote Control login errors don't match our updated machines. What changed?**

Two behaviors differed before v2.1.238. First, the cases that newer versions label `Signed out of Claude`, meaning you signed out on the machine, were reported as `JWT refresh failed: no OAuth token — run /login`. Second, the older builds gave up quickly: a single login refresh that got no answer made Claude Code stop Remote Control with `Claude.ai login expired — run /login to restore Remote Control`. Versions from v2.1.238 keep Remote Control running in that situation and retry while the connection's current credential is still valid.